**Q: I defined the 2024 text editor tool with the name `text_editor`, since that's what the type starts with. Is that right?**

No, the name doesn't follow the type here. In the Claude API beta Messages endpoint (POST `/v1/messages`), the text editor tool of version `text_editor_20241022` is defined with `type: "text_editor_20241022"` and `name: "str_replace_editor"`:

```json
{"type": "text_editor_20241022", "name": "str_replace_editor"}
```

For this version, `str_replace_editor` is the name by which the model calls the tool, and it is also the name that appears in `tool_use` blocks. Change your definition to use it, and update any code that dispatches tool calls by name so that it checks for `str_replace_editor` instead of `text_editor`.